Unlimited concurrent tool calls within a session are available on the `ant` CLI worker for self-hosted Claude Managed Agents (beta), but only by opting in with a value of `-1`. Any number above `1` caps concurrency at that many calls and follows the SDK's concurrency rules, while the default of `1` keeps calls sequential. The setting is `--max-concurrent-calls`. Under an `--on-work` script the poller does not honor it, so it belongs on the `ant beta:worker run` command started from that script.

```bash
ant beta:worker poll --max-concurrent-calls -1
```